How does an agent in Claude Managed Agents get its working material and its MCP credentials? Both come through the session, the stateful interaction created at `/v1/sessions`. Files, repos and memory stores are attached when the session starts up, under the name resources. Credentials for MCP are handled by reference, and the references that the session carries are vault IDs.